**Claude Code says a plugin "is blocked by your organization's policy and cannot be installed", yet our admin swears that plugin isn't named anywhere. How can both be true?**

The message covers three cases: managed settings block the plugin itself, its marketplace, or a dependency it needs. The full line is `Plugin "<name>" is blocked by your organization's policy and cannot be installed`, and a refused enable ends with `cannot be enabled` instead.

Some install or update refusals name the reason directly:

```text
Plugin "<name>" is from marketplace "<marketplace>", which is blocked by your organization's policy
Plugin "<name>" depends on "<dep>", which is blocked by your organization's policy
```

Ask your administrator which entry applies, and mention that it may concern the marketplace or a dependency rather than the plugin's own name.